Constrained agents, built for specific and bounded tasks, produced the early successes with AI agents, while autonomous agents promise greater scalability and flexibility. If built well, the autonomous kind could change the way companies operate. That comparison supported a prediction that in 2026 agents will start to have a measurable effect on business results in areas beyond coding. Its author was Boston Consulting Group (BCG), contributing to the 2026 State of AI Agents report from Anthropic.